In 2026, 80% of World Wide Technology employees reported using AI, up from 57% in 2025 and past a 70% industry benchmark. Attitudes moved too: a larger number of staff expressed excitement about AI, trusted that it is used fairly, and found AI tools helpful. The figures come from WWT's most recent Great Place to Work survey, which Anthropic cites in its case study of the company's Claude rollout.